Getting a finished visual to other people can mean downloading it as PowerPoint (PPTX), PDF, or HTML, passing it to Claude Code, sending it on to another app, or sharing the link that each artifact receives. That link stays private by default. Going the other way, starting material can come from DOCX, PPTX, or XLSX files or from a codebase. These are the import and export paths of Anthropic's Claude Design.